**Where `forceLoginMethod` applies in Claude Code**

`forceLoginMethod` is the Claude Code setting that directs which login method developers use. On v2.1.212 or later, it is applied by each of these login paths: the terminal, the VS Code extension, the Agent SDK, `claude setup-token`, `/install-github-app` and the gateway sign-in. Its effect on the terminal's interactive login screen, reached through `/login` or first-run onboarding, is limited. There, a value of `claudeai` or `console` pre-selects that method, and neither value should be relied on to block other logins.